`display_name`, `description`, `manifest_version`, `release_notes`, and `components` are the five plugin version fields that the Plugins API encrypts when a Claude Enterprise organization uses a customer-managed encryption key. The files stored for the version are encrypted with that same key. This applies to organizations that use such a key. The Plugins API, which inventories and manages plugins, is available to Claude Enterprise organizations only, and not to Claude Console organizations or organizations with HIPAA readiness enabled.